Submitting feedback or explicitly opting in allows the conversations involved to be used for improving Anthropic's models or products. Without either action, the default holds, and user data from Claude Team and Enterprise plans is not used to train Anthropic's models. Research groups on the Claude Team plan for scientists, a discounted Team subscription, are covered by that same default and the same exceptions.